**Reading Zoom's classic Contact Center scopes: recordings and variable logs**

The Zoom plugin, kept at `partner-built/zoom-plugin` in the anthropics/knowledge-work-plugins GitHub repository, is a Claude plugin for planning, building and debugging Zoom integrations. Its OAuth skill includes a reference file, `classic-scopes.md`, drawn from developers.zoom.us/docs/integrations/oauth-scopes/. An OAuth scope is a named permission granted to an app. The file lists Zoom's classic scopes, among them the `contact_center_*` family for Zoom Contact Center, and gives each one a short description and a list of associated APIs.

The recording scopes show how much a suffix matters. `contact_center_recording:read` is described as "View your contact center recording information." and has two APIs: List queue recordings and List a user's recordings. Its admin counterpart, `contact_center_recording:read:admin`, is described as "View all contact center recording information". It keeps those two APIs and adds List recordings and List engagement recordings.

The word "write" in a scope name does not always imply creating or updating. `contact_center_recording:write:admin` carries the description "Manage all contact center recording information", yet every API associated with it is a deletion:

- Delete a recording
- Delete engagement recordings
- Delete queue recordings
- Delete a user's recordings

Variable logs follow the same pattern. They have scopes of their own, apart from the scopes for variables. `contact_center_variable_log:read:admin` covers List variable logs and Get a variable log. `contact_center_variable_log:write:admin`, described as "Manage variable log information", has a single associated API, Delete a variable log.